**Organization link offers in the Verification Portal**

An organization link offer can appear in Anthropic's Verification Portal while an admin is working toward the **Platform Zero Data Retention terms** on Claude Platform. You can't reverse a link yourself. Linking also matters because accepting the terms in one linked organization can turn on zero data retention (ZDR) in the others. Before going any further with such an offer, ask your Anthropic account team.